Dropping a project's checked-in and private instruction files and the person's own from Claude Code's context comes down to filtering the instruction file list by kind. Whenever the list contains a `project`, `local` or `user` file, it is returned with every file of those kinds removed, while the organization's managed `CLAUDE.md` and the engine's memory stay. The engine's nested `CLAUDE.md` attachments on `Read` are not an event yet and still arrive. The filtering is done by the `prompt.context` hook of the agents-md mod when `instructionFiles` is set to `managed-only`.